Ingrid's platform team maintains a dozen codebases and discusses all of them in one Slack channel. She has typed "fix the bug in this thread" as a request to Claude, then noticed that her message never says which code she means.

When asking Claude Tag to fix a bug, name the repository in the prompt so that it is cloned before work starts. A short phrase at the beginning is enough, such as "in acme/data-pipeline". Ingrid rewrites her message this way:

```text
@Claude in acme/data-pipeline, reproduce the bug in this thread, fix it, and open a draft PR. Done means CI is green and the PR links back here.
```

Claude works in an isolated workspace and posts progress in the thread. It reads the repository through the channel's code connection, such as GitHub, which is required for bug fixing.